**I'm wrapping Claude Managed Agents session creation in an internal helper. Besides agent and environment, which options cover spend, slow tools and MCP logins, and is any of them now-or-never?**

Three fields on the create request cover those needs in the Managed Agents beta:

- `budget` caps spending with a hard ceiling on list cost. Its `amount` is a string of US cents, so `"500"` is $5.
- `async_tools` set to `{"type": "enabled"}` lets the agent keep working while tool calls run. It changes how your client answers tool calls.
- `vault_ids` references a vault of OAuth credentials for MCP tools that require authentication.

Treat `budget` as now-or-never. It can be attached only at creation, and a session created without one can't be given one afterward.